# Decision guide: choosing a North Star metric

The metrics-review skill in Anthropic's Product Management plugin (repository anthropics/knowledge-work-plugins) places a North Star metric at the top of every review. Below it sit L1 health indicators, which cover acquisition, activation, engagement, retention, revenue and satisfaction, and below those are L2 diagnostic metrics used for drill-down. When a user arrives with no hierarchy defined, the skill has Claude help identify the North Star and the key L1 metrics first, and only then continue.

The skill defines the North Star as the single metric that best captures the core value a product delivers to its users. A candidate can be tested with four questions:

1. **Is it value-aligned?** It should move when users get more value from the product.
2. **Is it leading?** It should predict long-term business success, such as revenue and retention.
3. **Is it actionable?** The product team should be able to influence it through its work.
4. **Is it understandable?** Everyone in the company should be able to grasp what it means and why it matters.

For a starting point, match the product to the skill's examples:

| If the product is a... | Example North Star |
|---|---|
| Collaboration tool | Weekly active teams with 3+ members contributing |
| Marketplace | Weekly transactions completed |
| SaaS platform | Weekly active users completing core workflow |
| Content platform | Weekly engaged reading/viewing time |
| Developer tool | Weekly deployments using the tool |

All five examples are measured weekly.